Before committing credits, a bookkeeper at a furniture brand wants to know which models are on offer and what one specific clip will consume. The QuickDesign CLI, which Claude drives through the QuickDesign skill in the claude-plugins-community repository, answers with a few commands that read QuickDesign's current model registry.

```bash
quickdesign video models
quickdesign image models
quickdesign cost
quickdesign cost --category video
quickdesign cost <slug> -d <duration> -r <resolution>
```

The first lists active video models and the second lists active image-edit models. Plain `quickdesign cost` shows all models grouped by category, and adding `--category video` narrows it to video. The last form gives the exact compute for one model and one set of parameters, with the model's slug, the duration and the resolution filled in. That final command is the one that answers the bookkeeper's question about a single clip.